Shirin is building a Claude Code plugin that bundles subagents and skills, and she tests it by dispatching background tasks. On her older install, the plugin's subagents and skills weren't suggested as she typed a new task, so she copied their names from her editor.

Claude Code v2.1.200 removed that chore in agent view, the research-preview screen for background sessions. Agent view began applying a `--plugin-dir` flag placed after `agents` to its own subagent and skill autocomplete in the dispatch input, the field where new tasks are typed, as well as to dispatched sessions. Position matters, so she puts the flag after the word `agents`:

```bash
claude agents --plugin-dir ./my-plugin
```

The flag itself had been accepted by `claude agents` since v2.1.142.